**Finding GLib for the main loop of a Linux Zoom meeting app**

Because the main loop requires GLib, the build looks it up with `pkg_check_modules(GLIB REQUIRED glib-2.0)` and `pkg_check_modules(GIO REQUIRED gio-2.0)`. Before those lines come `find_package(PkgConfig REQUIRED)` and `find_package(ZLIB REQUIRED)`. The build type is Debug, the C++ flags add `-std=c++11 -g -O0`, and the file opens with `cmake_minimum_required(VERSION 3.16)`. These settings form the top of the CMakeLists.txt template that the partner-built Zoom plugin (anthropics/knowledge-work-plugins) provides for the Zoom Meeting SDK on Linux.